**A standing rule and a late rule in one support chat**

A support assistant built on the Claude Messages API must stay brief from its first reply, and it should switch to billing topics only after the customer is transferred. Timing separates the two instructions. The late one becomes a `"role": "system"` entry in `messages`, which only supported models allow. The standing one belongs in the request's top-level `system` field, spelled `system_` in the Ruby SDK and `System` in the C# and Go SDKs.